A security researcher launches her coding assistant with a hand-picked list of tools. She had put the two file-search tools on that list, yet they never became available, and nothing told her why.

The explanation lies in how the `--tools` option of Claude Code behaved before version 2.1.162. On native builds with embedded search, the names Grep and Glob were silently ignored when listed. Claude Code 2.1.162 changed this: explicitly listing Grep or Glob in `--tools` now provides the dedicated search tools on native builds with embedded search. After updating to 2.1.162, she can name Grep, Glob or both in her `--tools` list on such a build and receive the dedicated search tools she asked for.